**Q: OAuth scopes for my simulation MCP server: is that a topic for the Scientific Computing group?**

It is not. The Scientific Computing Interest Group of the Model Context Protocol (MCP) community places authorization and identity mechanics out of scope. OAuth flows, scopes and token handling all belong to a different group, the MCP Authorization IG (IG stands for Interest Group). The fact that your server runs simulations does not move the question, because the subject is still how authorization works. Bring scope and token questions to the Authorization IG, and bring the scientific side of the same server, such as units, reproducibility, large datasets or long-running solver runs, to the Scientific Computing Interest Group.